**Q: Teammates have their own custom skills in our workspace. If I run the cleanup from the Claude Cookbook custom skills notebook, won't it wipe theirs too?**

Not unless one of theirs shares a name with the notebook's examples. The Python helper `review_and_cleanup_skills` fetches every custom skill in the workspace, then sorts them by `display_name`:

```python
notebook_skill_names = [
    "Financial Ratio Analyzer",
    "Corporate Brand Guidelines",
    "Financial Modeling Suite",
]
for skill in all_skills:
    if skill["display_name"] in notebook_skill_names:
        notebook_skills.append(skill)
    else:
        other_skills.append(skill)
```

Only skills in `notebook_skills` are deleted, and only when you call the helper with `dry_run=False`. Everything in `other_skills` is just printed in the inventory report. Because the match is on the display name alone, check the dry-run list before deleting.